A lawyer who prefers a desktop app to a terminal can set up the Claude for Legal plugins through Claude Cowork. The process begins with downloading Claude Desktop at claude.com/download and continues with obtaining access to Cowork. The remaining instructions are delivered as a video, linked from the QUICKSTART.md file of Anthropic's anthropics/claude-for-legal repository on GitHub.